An audit pipeline that consumes Claude's Activity Feed and never touches chats, files, or organization settings needs exactly one permission on its Compliance Access Key, the Claude Enterprise credential for the Compliance API. If that key covers the parent organization, the events it reads include the parent's own and those of every linked organization. The scope to select at creation is `read:compliance_activities`, and the other three scopes can stay unselected.